Tokens minted through an OIDC federation rule carry OAuth scopes such as "org:admin" or "workspace:inference". The Claude API's compliance activities feed, `GET /v1/compliance/activities`, records them as one space-separated string when the rule is created. A rule that authenticates as an OAuth app (`target_type` of "oauth_app") issues no tokens, which is why the string is empty in that case. The field is `oauth_scope`, on the activity `platform_federation_rule_created`.